A developer on a sales-tools team cannot reproduce a bug consistently. In their Windows app with embedded Zoom meetings, a notification sometimes fires twice and sometimes never fires at all.

The fast decision tree in the Meeting SDK Windows runbook of the Zoom plugin, a partner-built Claude plugin in Anthropic's knowledge-work-plugins repository, attributes random event behavior to listeners that were attached multiple times or detached too early. The developer therefore traces every place where the code registers an event handler, looking for paths that attach the same listener more than once, and every place where it removes one, looking for removal before the events have arrived. The runbook's other checks show the intended timing: handlers are registered when the SDK is initialized, and listeners are removed during component or app teardown.